Scalability and Resilience is the MCP Enterprise Interest Group's scope area for running the Model Context Protocol (MCP) at enterprise scale across regions and availability zones. The stateless protocol core that arrived in the 2026-07-28 release enables horizontal scaling without sticky sessions. The area therefore concentrates on failover, load distribution and reliability for mission-critical deployments.